Two requests in the same Claude message batch can carry different token limits and different prompts, because the Anthropic C# SDK takes those settings per request. In the entries below, the label `CustomID` is placed directly on each element of `BatchCreateParams.Requests`. Everything describing the message (`Model`, `MaxTokens`, `Messages`) is nested in the object next to that label, named `Params`.

```csharp
Requests =
[
    new() { CustomID = "short", Params = new() { Model = "claude-opus-5-6", MaxTokens = 256,
        Messages = [new UserMessageParam { Content = "Name a color." }] } },
    new() { CustomID = "long", Params = new() { Model = "claude-opus-5-6", MaxTokens = 1024,
        Messages = [new UserMessageParam { Content = "Describe a sunset." }] } },
],
```